**Requiring approval for every site**

An admin of Claude Desktop on third-party (3P) who is concerned about Claude acting on sites unprompted in the built-in browser has two options. The narrower one is restricting which sites Claude can open, which limits the sites it reaches with no question. The broader one makes the app ask the user about every site, but it gives up the Auto mode safety classifier's review of Claude's site actions, since that review stops when Auto mode is off. The broader option takes two settings: `autoModeEnabled` as `false` and `disableBypassPermissionsMode` as `true`.